# Troubleshooting: an MCP tool call fails on an old `basket_id`

**Symptom.** On a Model Context Protocol (MCP) server following specification version 2026-07-28, `create_basket` returned `"structuredContent": {"basket_id": "bsk_a1b2c3"}`. Much later, the following `tools/call` (abbreviated to name and arguments) fails, and the conversation does not recover:

```json
{
  "name": "add_item",
  "arguments": { "basket_id": "bsk_a1b2c3", "sku": "..." }
}
```

**Background.** The value `bsk_a1b2c3` is a state handle. Carrying it from one call to the next is the model's job, while the server stores the cart under that key and performs a lookup on each call. Once the server has discarded the cart, the lookup finds nothing.

**Check how the failure is reported.** The non-normative guidance on handles says that a call with an expired or unknown handle should produce a tool execution error that states the problem. Tool execution errors are tool results with `isError: true`. They cover API failures, input validation errors and business logic errors, and they hold feedback a model can act on to retry:

```json
{
  "jsonrpc": "2.0",
  "id": 4,
  "result": {
    "resultType": "complete",
    "content": [
      {
        "type": "text",
        "text": "Basket bsk_a1b2c3 has expired or is unknown. Call create_basket to start a new one."
      }
    ],
    "isError": true
  }
}
```

A message like this gives the model a recovery path, which is to create a new basket.

**Check the creation tool's description.** A handle lasts longer than any one connection, so the server should announce how long it keeps the state. If the description of `create_basket` is silent on this, add a statement such as "baskets expire after 24 hours of inactivity". The model can then see the policy at the moment it decides to create a basket.